Priya runs data intake for a small publishing house. Every week an editor asks her to pull different details out of manuscripts, and each time she writes another long JSON schema so that Claude on Amazon Bedrock returns structured data.

The Claude Academy course "Claude with Amazon Bedrock" teaches a flexible schema approach for this problem. Priya creates one generic tool called `to_json` whose schema accepts any object structure. She then describes the fields she wants in the prompt itself and tells Claude to call `to_json` with them. One tool serves every extraction task, and only the prompt differs from one job to the next.

The approach has a cost: its results are not quite as good as those of a dedicated schema written for a single task.